**Q: Claude Code hooks: how do I pick files to watch at session start? Relative paths OK?**

Return `watchPaths` from a `SessionStart` hook, the hook that runs when Claude Code starts a new session or resumes an existing one. The field goes inside `hookSpecificOutput` and holds an array of paths that Claude Code watches for `FileChanged` events during that session. The entries are absolute paths, so write each one out in full instead of relative to your project folder.

```json
{
  "hookSpecificOutput": {
    "hookEventName": "SessionStart",
    "watchPaths": [
      "/Users/dana/project/package.json",
      "/Users/dana/project/tsconfig.json"
    ]
  }
}
```